A real estate due diligence app hands a large pile of leases to an agent that splits the reading among many workers in the background. Users see only a spinner, and the developer is considering having each worker write status notes to a file.

Claude Managed Agents (beta, header `managed-agents-2026-04-01`) already exposes that activity for dynamic workflows, the feature in which an agent writes a program that the server executes as a workflow run. There are two places to look. Events about the run arrive on the session's event stream, so the app can follow the run there. For detail on individual workers, each agent in the run works in a session thread, and the developer can list those threads, read them and stream them. Dynamic workflows belong to the `multiagent_20261001` type, which is unavailable on Amazon Bedrock.